A platform engineer routes all Claude traffic through an LLM gateway whose rules match on the alias `acme-claude-sonnet`. He hesitates to tell the desktop app which real model sits behind the alias, fearing requests would arrive under the real model's ID and miss his routing rules.

That doesn't happen in Claude Desktop on third-party (3P). With `behavesAs` on an `inferenceModels` entry (Claude Desktop 4.29.0 or later), the app still sends the entry's `name` to the provider.

```json
{
  "inferenceModels": [
    { "name": "acme-claude-sonnet", "behavesAs": "claude-sonnet-5" }
  ]
}
```

His gateway keeps receiving `acme-claude-sonnet`. One thing does change: through an LLM gateway, sessions also assume the context window of the model that `behavesAs` names, here Claude Sonnet 5. He should confirm the alias really accepts requests that large, because requests past a model's real limit fail at the provider.